**Q: Does server-side context editing count as modifying history for the preserved-thinking check?**

A: No. Some Claude models run the preserved-thinking check, under which editing earlier turns can invalidate the thinking blocks that follow; Anthropic's Preserved thinking page lists those models. The check compares the conversation as your client sent it. Context editing (clearing old tool uses or thinking) and compaction (summarizing the conversation and continuing) are applied on the server, so what you sent is unchanged and neither registers as an edit. That makes them the safe way to clear context on those models. Perform the very same trim in your own code before calling the Claude API, and the conversation as sent has changed, so it does count as an edit.